**Q: For something like loan approvals, my instinct is that one agent is easier to defend to auditors than several working together. Does Anthropic agree?**

Yes. Anthropic's "Building Effective AI Agents" guide uses that very case: a single agent handling loan approvals with clear decision criteria is, it says, far easier to audit than a multi-agent system in which three different AI models collaborated on the recommendation.

More broadly, the guide recommends starting with single agents or sequential workflows (steps run in a defined order) when control requirements are high. It lists regulatory compliance, financial transactions and safety-critical operations in that category. The reasoning is that explaining exactly why a system made a specific decision to auditors, regulators or executives requires predictable, traceable behavior.